Chen looks after a very large monorepo, and the weekly whole-repository security scan keeps being cut off before it finishes.

When a Claude Security GitHub Action job times out, there are several fixes:

- Raise `timeout-minutes`, to at most 360. On Amazon Bedrock, also raise `role-duration-seconds` and the role's maximum session duration.
- Raise `scan_agents`, the number of scan agents that may run at once (1 to 256, default `8`).
- Lower `scan_effort` (`low`, `medium` or `high`, default `medium`) or `change_scan_effort` (`low` or `high`, default `low`).
- Set `suggest_patches: false`, which leaves out suggested fixes.

Chen might try:

```yaml
        with:
          scan_effort: low
          suggest_patches: false
```

If his team runs on Bedrock and he chooses a longer timeout, the two role limits need raising along with it.